**Volumes and limits allowed in a direct-path CMA template**

A hostPath volume, or a projection of a service-account token, ClusterTrustBundle or PodCertificate, disqualifies a SandboxTemplate used with `-claim-mode` `direct`. The permitted kinds are emptyDir, configMap, secret, persistentVolumeClaim, and projected volumes with a configMap or secret source. An init container or regular container lacking a cpu or a memory limit is disqualifying too, as is a missing `fetch` or `worker` container, a true `shareProcessNamespace`, or a pod without `automountServiceAccountToken: false`. For CMA sessions on Kubernetes, the direct-path preflight of `cma-dispatcher` makes this assessment.